Handling Zoom webhooks for many tenants means working out, for each incoming webhook, which tenant and token context apply before the routed API action is executed. Audit and retry state is persisted as the last step. This design keeps tokens and state in external stores and can involve one Rivet module or several. The Zoom plugin's rivet-sdk skill, in the anthropics/knowledge-work-plugins repository, calls it the "Multi-Tenant Event Router".